Reviewers reading a transcript from the top should meet the source document before the first user message. The full viewer of the claude-api skill's hill-climbing eval report puts it in that position when the runner records it on the case's results row rather than on a trace turn:

```json
"attachments": [{"kind":"pdf","ref":"baseline/inputs/case_3.pdf","alt":"source doc"}]
```

That fragment belongs in `results.jsonl`, with `ref` relative to the flow root. It fills the input-artifact slot, which holds the documents and images that a case gives to the Claude app.